Missing `/workspace` files, vanished Files API outputs, and repeated tool calls are all possible results of one operation in self-hosted Claude Managed Agents: the database restore. The first two can be prepared for. Copy the `/workspace` files of sessions that were created since the backup, and download the post-backup Files API outputs you need before the new release stops running. The repeated calls come from unfinished turns, which run a second time after the restore.